**Q: Leveled readers and "look at the picture" prompts are fine in K–2 phonics plans from `k12-lesson-plan-creation`, correct?**

No, both run against the skill's K–2 non-negotiables. The ELA reference of the `k12-lesson-plan-creation` skill, included with Claude for Teachers, lists three. First, there is no three-cueing, which means no picture, context or first-letter guessing to identify words. Second, phonics practice uses decodable text, built from patterns already taught plus known high-frequency words, and not leveled or predictable text. Third, the read-aloud is instructional, using complex, content-rich text chosen deliberately. A picture prompt for identifying a word breaks the first rule, and a leveled reader for phonics practice breaks the second.